To keep a streamed Claude request and the work done while reading it together in one OpenTelemetry trace branch, wrap both the Anthropic SDK call and the read loop in a span that your application starts. The wrapper is needed because of how nesting works for streams. Spans opened inside the read loop don't land under the SDK's span. They appear at the same level as it, as siblings of `anthropic.messages.create`.